**Q: Consolidated dataset shows one count, the raw export shows another. Which one does the daily-production-report skill use?**

It reports both and names which is which. In the Claude for Manufacturing plugin, the daily-production-report skill reads two kinds of input. The consolidated dataset, produced by the `data-consolidate` skill, is the primary input, and it carries the freshness picture and the classified key mismatches. The plan, output and downtime exports supply rows at their native grain. When the dataset and an export disagree on a count, the skill tells Claude not to pick a winner, on the grounds that "a discrepancy is a finding about the export, not a number to choose between."